Context-aware review is the Rubrik Code Guardian feature that lets a team apply its own business context and repository context to a code review. The Claude Marketplace listing for the product, an AI code security service powered by Claude, says the point is for results to fit how that particular team builds and ships its software.